InvokeModel and Converse differ in one respect that matters for Claude's mid-conversation system messages on Amazon Bedrock (bedrock-runtime): the feature is available through InvokeModel only. Converse does not support it. A mid-conversation system message is a `role: "system"` entry appended to `messages` where a new instruction starts to apply, which leaves the cached prompt prefix unchanged. On bedrock-runtime the feature is stable for twelve listed models, among them Claude Opus 5.6, Claude Sonnet 5.6 and Claude Haiku 5.5, and the InvokeModel condition holds for all of them.